Whether a tab operation worked decides what your executor sends back to the Claude API. If the browser could not close the tab Claude named, reply with a plain error message, set `is_error: true`, and leave the tab report out entirely. If the operation went through, do the opposite: send the tab report by itself, without text or images, since the API writes Claude's message for you. That report is the `browser_state` content block, and this either-or rule governs `switch_tab`, `close_tab`, `new_tab`, and `list_tabs` in the browser use tool (`browser_toolset_20260801`).